To get a change big enough for an eval to measure, a developer iterating on a Claude-powered app should look past line-level rephrasing. If a section of the prompt produces the unwanted behavior, rewrite that section. If the app lacks a rule or a capability, add it. Effects below the eval's noise floor are accepted or rejected mostly at random, which is why hill-climbing calls for fixing the targeted behavior at its root.